**Q: What's the cleanest way to drop a single tool from an existing Managed Agents session? I can't find anything like a remove operation.**

Send the list without it. In Claude Managed Agents (beta), an update to `tools` or `mcp_servers` is a full replacement, so the array that you provide becomes the new value. Nothing is merged.

That gives one procedure for adding, editing and removing:

1. `GET` the session to read the current array.
2. Modify the array, here by taking out the unwanted entry.
3. `POST` it back.

The same rule is a hazard when you skip the first step, because any existing entry missing from your array is lost for that session. The update requires an `idle` session with no open workflow run, and the underlying agent is unaffected.